No error warns a developer who leaves an object open-ended in a Claude structured outputs schema and hopes Claude will choose the keys. The request goes through, and that object arrives as `{}`. Claude is restricted to listed keys because objects must set `additionalProperties` to `false`, and here the list has nothing in it. The thing to inspect is the object's `properties` keyword: if it is missing or empty, the Claude API still accepts the schema, but an empty object is all that can be returned. Listing each wanted key under `properties` resolves it.